Adaptive thinking is requested with `thinking: {type: "adaptive"}`, a shape that has no `budget_tokens` field. Older Claude API code may still use the budget-based form, `thinking: {type: "enabled", budget_tokens: N}`. Rewriting the older form into the adaptive one counts as a breaking parameter change in a move to a newer Claude model, and it is among the edits that the `claude-api` Agent Skill makes through `/claude-api migrate`.